**Allowing one outside read in Claude Code's auto mode**

A user may want to let Claude Code read something outside the working directories once, without giving up the chance to be asked about the next such read. Auto mode prompts before reads of that kind, and version 2.1.284 extended the prompt to cover this case. The option that approves only the current read and keeps later prompts coming is worded "Yes, but ask again next time".